**A teammate says the Case bucket is optional for EFS. We're on Claude Models on Google Cloud (Anthropic managed). Can we skip it?**

Not on your platform. Enterprise Frontier Safeguards (EFS, in beta) requires a Case bucket on Claude Models on Google Cloud (Anthropic managed) and on Claude Platform on AWS. The Case bucket is where Anthropic sends a workspace's Transcripts and Safety Cases in a form that your team can read.

You also need a Safety data bucket, which EFS always requires. It's the bucket in your own cloud account that a workspace uses for Sealed Safety Data (encrypted prompts, responses, and model reasoning). On your platform the bucket is in Google Cloud Storage. One bucket can serve as both the Safety data bucket and the Case bucket, so plan on using one for both.